`archived_at` is the field that tells when a Claude Managed Agents agent was archived. In the Ruby SDK it is read from the object returned by `client.beta.agents.archive(agent.id)`, the beta-namespace call that archives the agent. Calling `iso8601` on the value formats that time as a string, ready for printing.

```ruby
archived = client.beta.agents.archive(agent.id)
puts "Archived at: #{archived.archived_at.iso8601}"
```